**How to set up a vault for a Claude Managed Agents session over HTTP**

In Claude Managed Agents (beta), a vault holds credentials that Anthropic manages, and sessions use them once the vault is attached. These steps cover the order of the calls. Every request needs an API key, an `anthropic-version` header such as `2026-10-21`, and `anthropic-beta: managed-agents-2026-04-01`. Request bodies are omitted here.

1. Create the vault with the CreateVault operation.

```
POST /v1/vaults
```

2. Confirm that it exists. ListVaults shows your vaults, and GetVault returns the details of a single one.

```
GET /v1/vaults
GET /v1/vaults/{vault_id}
```

3. Add a secret with CreateCredential. Credential endpoints sit underneath their vault, so the vault's ID is part of the path.

```
POST /v1/vaults/{vault_id}/credentials
```

4. Check what the vault now contains with ListCredentials, which lists the credentials in the vault named in the path.

```
GET /v1/vaults/{vault_id}/credentials
```

5. If the secret you stored is an MCP OAuth credential, validate it with McpOauthValidate. This operation is a `POST` on the individual credential.

```
POST /v1/vaults/{vault_id}/credentials/{credential_id}/mcp_oauth_validate
```

6. Attach the vault to the session by supplying its ID in `vault_ids`.

The vault has to come before the credential, since step 3 cannot be addressed without a `vault_id`.